**Tracking down a missing connector in a Slack DM**

Nadia, a data analyst at a company on the Team plan, messages Claude one-to-one in Slack and asks it to query an internal tool. Claude says it has no access to that service.

A one-to-one DM with Claude Tag (Claude in Slack) uses the connectors on her own claude.ai account, so she works through these checks in order:

1. Her Claude account must be connected. DMing `@Claude` prompts her to connect if it isn't.
2. The connector must appear at claude.ai/customize/connectors/yours and must not ask her to connect it.
3. If it's a custom connector on a Team or Enterprise plan, an Owner has to add it to the organization before she can connect it.

After connecting or reconnecting the connector on claude.ai, Nadia sends Claude a new top-level direct message, because existing DM threads don't pick up the change.